When a shell command in a Claude Desktop Code session asks for approval even though an allow rule seems to cover it, check whether the rule names a variable. Version 5.11492.5, dated 2026-11-13, made some variable-naming shell allow rules no longer match, which sent those commands to the approval prompt. The example given for the affected pattern was `Bash(NODE_ENV*)`.